**I assumed a Claude Enterprise rollout is finished once IT completes the technical configuration. Am I missing something?**

You are missing three phases. The enterprise admin guide describes a Claude Enterprise rollout in four of them:

1. Technical setup
2. Launch
3. Enablement
4. Scaling adoption

Technical setup is only the first. After it come the launch, then enablement, and finally scaling adoption, so plan for work beyond the configuration. The guide is linked from Claude Academy's "Set up and govern Claude Code" page, which also offers a communications toolkit with ready-to-send Slack, Teams, and email templates for every stage of the rollout.